**Q: I'm on Windows without git and setting up my Code-with-Claude Makers Cardputer. I assumed `/maker-setup` would use the same `.tar.gz` pipeline as on a Mac. Does it?**

It doesn't. For Windows without `git`, the cwc-makers plugin's `/maker-setup` command gives a separate PowerShell line that downloads a zip file:

```powershell
curl.exe -L -o bwc.zip https://github.com/moremas/build-with-claude/archive/refs/heads/main.zip; tar -xf bwc.zip; Rename-Item build-with-claude-main build-with-claude
```

The line calls `curl.exe` to save `main.zip` from moremas/build-with-claude as `bwc.zip`, extracts it with `tar -xf`, and uses `Rename-Item` to turn `build-with-claude-main` into `build-with-claude`. The macOS and Linux version instead pipes `main.tar.gz` straight into `tar xz`. The command notes that `curl` and `tar` come out of the box on Windows 10+, and it tells Claude not to install `git`.